Three small objects can cover both allowed units and the no-unit case for a Claude API `get_weather` tool whose `input_schema` has `"required": ["location"]` and a `unit` enum of `celsius` and `fahrenheit`. San Francisco uses one unit, Tokyo uses the other, and New York leaves `unit` out, which shows Claude the parameter is optional. The objects form an array stored under `input_examples`, a key placed within that tool's definition in the request's `tools` parameter.

```json
"input_examples": [
  {"location": "San Francisco, CA", "unit": "fahrenheit"},
  {"location": "Tokyo, Japan", "unit": "celsius"},
  {"location": "New York, NY"}
]
```